**Q: I assumed Plan mode in Claude Code meant no shell commands at all, yet Claude just ran one. Bug?**

That isn't necessarily a bug, because the assumption is off. In Claude Code's `plan` permission mode, Claude explores by reading files and also by running shell commands. The condition is that it does so as your session allows, so being in `plan` mode is not a blanket approval for every command either.

On naming: `plan` is the mode's identifier, and Plan is the label you see for it in the CLI and in the VS Code extension. It is one of six permission modes, which are the settings that control how Claude Code approves tool calls. The other five are `default`, `acceptEdits`, `auto`, `dontAsk`, and `bypassPermissions`.